**How to Run the AI Policy Diff in the aia-generation Skill**

The aia-generation skill in the ai-governance-legal plugin (Anthropic's claude-for-legal repository) includes a step called the AI policy diff. It compares a proposed AI use case with the commitments the company has made in its own AI policy, and the skill says every AI impact assessment should include it.

1. **Load the commitments.** They are recorded in the plugin's practice profile:

```
~/.claude/plugins/config/claude-for-legal/ai-governance-legal/CLAUDE.md
```

2. **Look for the four common kinds of drift.**
   - The policy prohibits AI use in a category, and this use case falls in that category. The instruction is to stop.
   - The policy requires human review, but the deployment has no human step. The design needs to change.
   - The policy requires disclosure to affected parties, but the disclosure mechanism has not been built.
   - An approved vendor list exists, and this vendor is not on it. A procurement step is required.

3. **Flag every mismatch.** Either the policy or the design has to change before deployment.

4. **Write concrete conditions.** Product and engineering receive a conditions list with owners and deadlines. The skill rejects "add oversight" and offers this model instead: "add a human review step before any automated email is sent, owner: [product lead], before launch."

5. **Check a new vendor's paperwork.** When a new vendor is involved, the skill has Claude flag that `/ai-governance-legal:vendor-ai-review` should be run before production if no AI addendum has been reviewed for that vendor.